**Adding managed identity workloads next to AKS pods**

A team that first federated its AKS (Azure Kubernetes Service) pods with the Claude API may later add VMs or Functions that use a managed identity in the same Microsoft Entra tenant. The wizard's 7,500-second limit suits default AKS tokens, but managed identity tokens can span 24 hours. Raising the federation issuer's `max_jwt_lifetime_seconds` to `86400` handles both kinds. Weigh the tradeoff first: the longer the accepted lifetime, the longer a stolen Entra token can still be exchanged.